**Q: Our sandbox image just runs `ant beta:worker run` on startup. We're about to give some agents memory stores. Any reason to change the image?**

Yes. A per-session container in a self-hosted Claude Managed Agents environment has two valid entrypoints: the CLI command `ant beta:worker run`, or an SDK call to `EnvironmentWorker(...).handle_item()`, which services one already-claimed work item without polling. Either works for sessions without memory.

Once a session attaches memory stores, `handle_item()` is required, because the `ant` CLI worker doesn't mount stores. Replace the entrypoint with a small Python program that calls `handle_item()`, or use `handleItem()` in TypeScript or `HandleItem()` in Go. Its IDs fall back to `ANTHROPIC_WORK_ID`, `ANTHROPIC_ENVIRONMENT_ID` and `ANTHROPIC_SESSION_ID`, and the per-session secret falls back to `ANTHROPIC_WORK_SECRET`.